When a custom shortcut in `~/.claude/keybindings.json` doesn't work, Claude Code may already have logged why. It records a warning if the JSON is invalid, a context name is invalid, an action name is unknown, or a modifier is misspelled. It also warns about a binding duplicated within one context, a clash with a reserved shortcut, and a space beside `+` in a key string. These warnings go to the debug log, and launching Claude Code with the `--debug` flag shows the details.